**Lifesight and Its Connector for Claude**

Lifesight appears in the Claude marketplace on claude.com, where it calls itself an agentic marketing measurement platform. By its own description, the platform joins two methods, Marketing Mix Modeling (MMM) and Causal Attribution, and uses them to measure incremental marketing ROI (return on investment), to forecast outcomes and to optimize budgets. Lifesight states its aim as helping teams understand incremental marketing ROI and make confident budget decisions.

The Lifesight connector is the link between Claude and a user's Lifesight workspace. Once the link is in place, the user asks questions in natural language. The subjects open to this kind of exploration are channel contributions, saturation, causal attribution, geo experiments, creative and tactic spend, data-source health, spend anomalies and saved plans. A marketing analyst might, for instance, ask Claude about the contributions of different channels and then follow up with a question about saturation.

Behind these conversations sit 22 tools, which the connector provides for marketing measurement and budget planning. A setup guide accompanies the connector, and it contains example questions that help new users begin.

Lifesight's listing also makes a claim about the form that answers take. It says that results come with units and provenance, meaning that a figure arrives with its unit of measure and an indication of where it came from. The listing adds that data that is unavailable, and any limitations, are clearly identified.